An open-source maintainer, Aiko, is preparing a Claude Code cloud environment and has generated a GitHub token. She plans to store it on the environment so that Claude's requests to GitHub are authenticated.

That step is unnecessary, and the stored token wouldn't be sent. Network secrets are keys that Anthropic's agent proxy adds to outgoing requests for listed hosts, but the proxy never attaches one to GitHub requests. The GitHub proxy authenticates those requests instead, so GitHub needs no network secret.

Aiko should know of two similar gaps while she plans the rest of her keys. Requests to some content delivery networks (CDNs) skip the agent proxy and therefore never carry a secret. Claude Code's telemetry export doesn't get one either, so a network secret can't supply the credential for an OpenTelemetry collector that requires one.